**The `listen` and `upstreams` blocks in the Cloud Run example for Claude apps gateway**

The `listen` block of `gateway.yaml` describes the gateway's bind address and front end, and `upstreams` names the model provider. In this worked example, which is not a supported production deployment, Claude apps gateway sits on Cloud Run behind an internal load balancer and forwards to Google Cloud's Agent Platform:

```yaml
listen:
  host: 0.0.0.0
  port: 8080
  public_url: https://claude-gateway.internal.example.com
  trusted_proxies: [169.254.0.0/16, <your-proxy-only-subnet-cidr>, <your-load-balancer-ip>]
upstreams:
  - provider: vertex
    region: <your-region>   # one that offers your models, or global
    project_id: <your-project>
    auth: {}
```

An empty `auth: {}` selects Application Default Credentials, taken from the runtime service account.